**Swapping the GitHub token on an existing Managed Agents session (Ruby)**

When the token for a mounted `github_repository` resource changes, a Claude Managed Agents session can be given the new one in two steps. First, list the session's resources to find the repository's ID, for instance `listed.data.first.id` when it is the first entry. Second, send that ID with the session ID and the replacement token. The Ruby method that finishes the rotation is `client.beta.sessions.resources.update`.

```ruby
listed = client.beta.sessions.resources.list(session.id)
client.beta.sessions.resources.update(listed.data.first.id,
  session_id: session.id,
  authorization_token: "ghp_your_new_github_token")
```